Skill and plugin sync from claude.ai to Claude Code removes two chores, according to Anthropic's changelog. Users don't have to install a skill or plugin twice, and they don't have to keep two copies of it in step. The sync covers skills and plugins enabled on a claude.ai account, and it reaches Claude Code sessions in the terminal that are signed in with that same account.